**I assumed the inventory reports on our EFS bucket list only current objects and their sizes. Is there more in them?**

There is more. A customer-held S3 bucket for Enterprise Frontier Safeguards (EFS) on Claude Platform has four S3 Inventory configurations, all with `included_object_versions = "All"`, so they are not limited to current versions. Each runs `Daily`, writes `Parquet`, and adds six optional fields:

```hcl
inventory_fields = ["Size", "LastModifiedDate", "ETag", "StorageClass", "IsMultipartUploaded", "EncryptionStatus"]
```

The reports stay in the same bucket. `anthropic-slab` (for `slab/`) and `anthropic-media` (for `media/`) deliver under `inventory`. `anthropic-safeguards-slab` and `anthropic-safeguards-media`, which cover the same folders under `safeguards-data/`, deliver under `safeguards-data/inventory`.